**One of our people says their laptop is no longer trusted in Claude, and they don't remember removing it. Can I find out why it happened?**

Check the Compliance API. When a trusted device (a device that can confirm a user's identity for sensitive actions) is removed from a user's account, `GET /v1/compliance/activities` returns a `trusted_device_revoked` activity. Its `reason` field states why the device trust was removed and takes one of four values: `"org_member_removed"`, `"superseded"`, `"unspecified"` or `"user_revoked"`.

You can pull only these records with the type filter and then read `reason` on the matching one:

```
GET /v1/compliance/activities?activity_types[]=trusted_device_revoked
```